**DevTools in the Zoom client's embedded browser**

DevTools are supported by the browser embedded in the Zoom client, says the Zoom Apps SDK Debugging Guide in the Zoom plugin for Claude. On Windows, a developer opens the Zoom client, opens the Zoom App, right-clicks inside the app panel and selects "Inspect Element" if that option is available. Whether DevTools can be opened depends on the Zoom client's version and settings, and not all surfaces support it.